**After a verification run in the code-modernization plugin, what does the result look like, and who decides it? I'd worry about the model grading its own work.**

Each module gets exactly one verdict from the `modernize-verify` command: PROVEN, PARTLY PROVEN or NOT PROVEN. A script computes that verdict, working from files that the script parses itself. So the outcome is a per-module label calculated from those files. This is how the command is described in the 1.0.0 changelog of the code-modernization plugin for Claude Code, which presents `modernize-verify` under the heading of independent proof.